A contributor unsure whether a change to Anthropic's desk pet firmware would be accepted should expect that it likely will not be. Adding a feature, a pet or a screen is declined, and so are refactors, style changes and dependency bumps. Anyone porting the firmware to another board is directed to fork it. These rules appear in the CONTRIBUTING.md of the GitHub repository anthropics/claude-desktop-buddy, a reference implementation of a device that connects to Claude over BLE (Bluetooth Low Energy).